# Worked example: a five-room workshop on Android

Suppose a Kotlin app built on the Zoom Android Meeting SDK has to divide a workshop into five breakout rooms, the smaller groups split off from a meeting. The calls below come from the breakout rooms reference in the Zoom plugin, a partner-built Claude plugin in anthropics/knowledge-work-plugins.

The app first reaches the breakout room controller through the meeting service and asks it for two helpers, a creator for making rooms and an admin for managing them.

```kotlin
import us.zoom.sdk.ZoomSDK

val zoomSDK = ZoomSDK.getInstance()
val meetingService = zoomSDK.meetingService
val boController = meetingService?.inMeetingBreakoutRoomController

val creator = boController?.getCreatorHelper()
val admin = boController?.getAdminHelper()
```

It then creates the five rooms and compares the returned error code with `SDKError.SDKERR_SUCCESS`. A room with a chosen name would use `creator?.createBreakoutRoomWithName("Engineering")` instead.

```kotlin
val error = creator?.createBreakoutRoom(5)
if (error == SDKError.SDKERR_SUCCESS) {
    Log.d("Breakout", "Rooms created")
}
```

The admin helper handles the rest of the session.

```kotlin
admin?.openAllRooms()
admin?.assignUser(userId, roomId)
admin?.assignUser(userId, newRoomId)  // Removes from old room
admin?.broadcastToAll("Please return in 2 minutes")
admin?.closeAllRooms()
```

The second `assignUser` call is how the reference moves an attendee: assigning the same user to a new room takes them out of the old one.

Role matters for each of these steps. According to the reference's permissions table, a host or a co-host may create, open and close rooms, assign participants and broadcast messages. Moving a participant from one room to another is reserved for the host, so a co-host running this workshop could not perform the move. An ordinary participant is allowed none of these actions.